A mobile app's backend developer is reading an example sign-in system and asks how long each kind of credential it hands out stays good, and what each one contains.

In Anthropic's guide "Scaling agentic coding across your organization", the sample `AuthSystem` written as Claude Code's response issues JWTs through `jwt.encode` with the `HS256` algorithm. Every payload has four fields: `user_id`, `type`, `exp` (the expiry) and `iat` (set to the current time). The access token looks like this:

```python
payload = {
    'user_id': user_id,
    'type': 'access',
    'exp': datetime.utcnow() + timedelta(hours=self.access_token_expire_hours),
    'iat': datetime.utcnow()
}
return jwt.encode(payload, self.secret_key, algorithm='HS256')
```

Access tokens (type `access`) expire after 1 hour by default, through the constructor argument `access_token_expire_hours`. Refresh tokens (type `refresh`) last 30 days by default, through `refresh_token_expire_days`. Password reset tokens (type `reset`) expire after 1 hour, a value written directly into `_generate_reset_token`.